**`engines` in a Claude Code marketplace plugin entry**

`engines` is an object in a plugin entry of a Claude Code `marketplace.json`. It states the Claude Code versions that the plugin works on, as a semver range under the `claude-code` key. The field requires Claude Code v2.1.323 or later. Versions v2.0.15 through v2.1.75 reject the whole `marketplace.json` if any entry has the field, so omit `engines` from every entry to keep the marketplace working on them.

```json
"engines": { "claude-code": ">=2.1.400" }
```